The team-chat skill of the partner-built Zoom plugin, kept in the GitHub repository anthropics/knowledge-work-plugins, includes a page titled "Security Best Practices". Its first recommendation under the Webhooks heading concerns incoming webhook requests, which are the calls that Zoom sends to an integration's endpoint. The page advises verifying those requests, and it names the method to use: Zoom's verification mechanism for Team Chat subscriptions.